The AGENTS.md of the "Ship Your First Managed Agent" workshop (anthropics/cwc-workshops) maps learner requests to the workshop's four parts and tells the coding agent to match intent, not wording. "Get the agent online" or "start" means Part 1. "Give it a team of investigators" or "add multiagent" means Part 2. "Give it memory" means Part 3, and "let it write a postmortem PDF" means Part 4. A request of "next" points to the lowest-numbered part that is still a stub, meaning its functions are not yet implemented.